# How to give a Managed Agents session a user's GitHub credential (Python SDK)

In Claude Managed Agents, a vault is a container of credentials for one end user. These steps use the Anthropic Python SDK, where the calls live under `client.beta`.

**1. Create the vault.** The `display_name` appears in the Console. The `metadata` dict typically carries your internal user ID, which lets you map the vault back to a record in your own database.

```python
import os
from anthropic import Anthropic

client = Anthropic()
GH_TOKEN = os.environ.get("GITHUB_TOKEN")

vault = client.beta.vaults.create(
    display_name="Cookbook demo user",
    metadata={"internal_user_id": "u_demo_001", "team": "engineering"},
)
```

**2. Add a credential under it.** Credentials live inside a vault, and each one pairs an MCP (Model Context Protocol) server URL with the token used when the agent calls that server. For the GitHub Copilot MCP server, the simplest form is a static bearer token, which is a GitHub personal access token (PAT).

```python
credential = client.beta.vaults.credentials.create(
    vault_id=vault.id,
    display_name="GitHub Copilot",
    auth={
        "type": "static_bearer",
        "mcp_server_url": "https://api.githubcopilot.com/mcp/",
        "token": GH_TOKEN,
    },
)
```

**3. Name the vault when you create the session.** Here `agent` and `env` are an agent and an environment that you created earlier.

```python
session = client.beta.sessions.create(
    environment_id=env.id,
    agent={"type": "agent", "id": agent.id, "version": agent.version},
    vault_ids=[vault.id],
    title="Operate demo",
)
```

On every tool call, the API looks up the credential whose MCP server URL matches the server being called. The agent never sees the token. The agent definition needs no credential details either: it lists the MCP server as usual, and the wiring happens at session creation.